**Can Claude bring new documents into PaperOffice, and does it cope with handwriting?**

It can do both through the PaperOffice plugin in the Claude marketplace. Claude can import documents into the PaperOffice account and classify them. For turning images into text, it can run what PaperOffice calls AI-OCR, with OCR meaning optical character recognition. According to PaperOffice, AI-OCR covers print, tables and handwriting, and the plugin's tool list includes `po_aiocr_analyze`. Managing the versions of a document is also among the things Claude can do there.